**Q: I'm pretty new to this. Half the time the AI gives me something bland, and the other half it answers a question I didn't really ask. What am I doing wrong?**

Those are two separate problems, and Anthropic's guide "Best practices for prompt engineering for 2026" gives each its own fix. For a response that is too generic, add specificity, include examples, or explicitly request comprehensive output. One suggested phrase is asking the AI to "go beyond the basics." The guide's dashboard prompt, for instance, ends with "Go beyond the basics to create a fully-featured implementation."

When the response is off-topic or misses the point, the guide's advice is to state your actual goal more explicitly and to provide context about why you are asking.